`messageBatches.get` is one IAM permission that covers two routes on Claude Models on Google Cloud (Anthropic managed). It allows reading a message batch's metadata with `GET /v1/messages/batches/{message_batch_id}` and downloading the batch's results with `GET /v1/messages/batches/{message_batch_id}/results`. The predefined Admin, User and Viewer roles all include it, which means that `roles/claude.viewer` can read batch results.